**Q: We're moving our Claude Managed Agents memory setup from the Claude API to Amazon Bedrock. Does anything change?**

Two things change for memory stores, the beta feature that keeps text documents across sessions.

First, the header. On Amazon Bedrock, memory store requests carry the `managed-agents-2026-04-01` beta header. Drop `agent-memory-2026-07-22`, which you used for those calls on the Claude API; it should not be sent on Bedrock.

Second, how the agent gets at the store. On the Claude API, an attached store appears as a directory in the session's sandbox. On Bedrock there is no such mounted directory, and the agent accesses the store using memory tools that the service runs. To configure this, follow AWS's documentation.